For the less demanding build when linking Claude ticket classification to a support ticket system, have your own code collect the newest tickets according to a schedule and route each one as it is collected. Implementing this is easier than receiving webhook events from the ticket system. The schedule needs care, however: frequent fetches might call the ticket system needlessly, and infrequent fetches might make the router too slow. This scheduled design is known as pull-based integration.